**Q: We're on Enterprise and nobody can find Claude Whiteboards, but my friend's company on Team has it. Is it a Team-only feature?**

No, Enterprise includes it. The difference is the default setting. Claude Whiteboards is on by default on Team plans, while on Enterprise plans it stays off until it's turned on in Organization settings > Artifacts.

Claude Whiteboards, the shared board for working through ideas with Claude, is in beta on five plans: Pro, Max, Ultra, Team, and Enterprise. It runs on web, Claude Desktop, and Claude Mobile. It isn't available in Claude for Teachers yet.